`limits` is the array in each entry from `GET /v1/organizations/rate_limits`, the beta List Organization Rate Limits endpoint of the Claude API, that holds the limiter values for the entry's rate-limit group. Its items are `BetaOrganizationRateLimitValue` objects with two fields. The string `type` names the limiter, for example `requests_per_minute` or `input_tokens_per_minute_cache_aware`. The number `value` is the limit configured for that limiter type. One item, with a placeholder number:

```json
{
  "type": "requests_per_minute",
  "value": 0
}
```